Repeating the same configuration and the whole conversation on each turn ends when an agent is migrated off a Messages API loop, where `client.messages.create()` needed `model`, `messages` and `tools` every time. In Claude Managed Agents (beta), two objects share that information. History is kept by the session, so your client stops passing it back. The model, system prompt and tools are part of the agent definition, created in Python like this (shown without a system prompt):

```python
agent = client.beta.agents.create(
    name="Task Runner",
    model="claude-opus-5-6",
    tools=[{"type": "agent_toolset_20260401"}],
)
```